**Q: I manage several businesses in SearchAtlas, and before a review I want everything about just one of them pulled together. Is there a command in the SearchAtlas Toolkit for that?**

Use `/business-report`. In the SearchAtlas Toolkit plugin on the Claude marketplace, it is a single-business deep dive. The command pulls six kinds of data from SearchAtlas: OTTO project data, the brand vault, Site Explorer, Google Business Profile (GBP), PPC (pay-per-click advertising) and LLM visibility. It then presents a structured report with actionable recommendations. Its scope is one business; for a listing across your whole SearchAtlas account, the plugin's `/my-account` command is the one that gives an overview.